After porting a billing library to a new language, a developer faces a list of failing tests and can't tell which ones the port caused. He is tempted to disable a few. Anthropic's Claude Code Migration Kit rules that out in its `CLAUDE.md`, under the principle "The old code is the spec."

The old code stays runnable until behavior matching, the kit's sixth and final step, is done. When a test fails on the new code, it is run on the old code before being classified. If it fails there too, the failure is inherited rather than caused by the migration.

The file forbids skipping, deleting or weakening a test to make a work queue shrink. A test that passes but runs slowly is handled differently: it goes in a ledger, not a commit.